**So I'm reviewing a teammate's pull request that adds Claude prompt caching in TypeScript, and the test run fails with `TypeError: Cannot read properties of undefined (reading 'messages')`. He thinks the client wasn't constructed properly. What would you check first?**

Check whether the call goes through `beta.promptCaching`. The typical cause of this error is an upgraded SDK or an outdated code example, and the offending line looks like this:

```typescript
client.beta.promptCaching.messages.create(/* ... */);
```

The TypeScript SDK offers prompt caching on `client.messages`, without the beta prefix. Have him delete `beta.promptCaching` so that the line becomes the ordinary Messages call:

```typescript
client.messages.create(/* ... */);
```

Caching itself is requested with `cache_control`, set at the top level of the request or on blocks.